A café owner gets two emails from the same coffee roaster. One says last week's payment went through. The other lists an invoice number, an amount and a due date. They look alike, and he once archived the wrong one.

The inbox-manager skill in Anthropic's Small Business plugin separates them by whether money has moved. A bill asks for money that has not moved yet, and it shows an invoice number, a due date, an amount owed, or payment instructions. A receipt confirms money that already moved.

Bills go to the `ap-processor` skill, which stages the entry and proposes a payment run for separate approval. Receipts are generally handled and filed, although a receipt over the owner's threshold also goes to `ap-processor`. The skill warns that getting this backwards leaves a bill sitting in the archive until it goes past due.